**"Learn to work agentically" in AI Fluency for Scientists**

"Learn to work agentically" is a part of AI Fluency for Scientists, a Claude Academy course in beta. Working agentically means handing an AI a whole workflow and knowing whether you can trust the result. The course contrasts this with a chat, where you direct every step and so save time only while you are there. By the end of this part, learners have a tested skill that does some of their work the way they would, and an agent that reports on their field every week.